**We're mostly a Ruby and PHP shop and want the tool runner to use message threads. How recent must our Anthropic SDKs be?**

Ruby needs 2.2.0 or later, and PHP needs 1.2.0 or later. For message threads (beta, Messages API), one minimum release per language covers three things: the thread helper, the `thread` request parameter and the tool runner's `thread` option.

| SDK | Minimum version |
| --- | --- |
| Ruby | 2.2.0 |
| PHP | 1.2.0 |
| Python `anthropic` | 2.2.0 |
| TypeScript `@anthropic-ai/sdk` | 1.2.0 |
| Go `github.com/anthropics/anthropic-sdk-go/v2` | v2.2.0 |
| Java | 3.2.0 |
| C# `Anthropic` | 13.2.0 |

Rust is the exception: its SDK accepts the `thread` parameter but ships no helper.